A data analyst asked to re-pull a revenue figure from a report finds that many documents cite only the vendor's name, which leaves her guessing at the company, period and field that were queried.

The earnings-preview-single skill in the S&P Global plugin (anthropics/financial-services on GitHub) forbids that. For raw S&P Capital IQ data such as revenue, EPS, prices or market cap, each appendix row must name the MCP function used, meaning the tool call that fetched the data, along with its key parameters. The format is:

```
S&P Capital IQ — [function_name](identifier='[TICKER]', line_item='[item]', period_type='[type]', period='[Q# FY####]')
```

Writing just "S&P Capital IQ" with no detail is not allowed. The skill's reason is that the reader must know exactly which data point from which tool call produced the number.